A finance manager at a regional hotel group has to sign off on a summer promotion. He wants to see where the money goes, what could go wrong, and who still has to approve.

The last three sections of the brief from the campaign-plan skill in Anthropic's Marketing plugin cover this. Budget Allocation appears when a budget is provided. It breaks spending down by channel or activity, separates production costs from distribution costs, and recommends a contingency, typically 10-15%.

Risks and Mitigations lists 2-3 potential risks, such as timeline, audience mismatch, or channel underperformance, with a mitigation strategy for each. Next Steps closes the brief with immediate action items to kick off the campaign, the stakeholder approvals needed, and key decision points.

To get the spending breakdown, the hotel's marketer must give a budget range or tier when running `/campaign-plan`.